**New to this. What kind of customer data actually helps Claude build personas that aren't just guesses?**

Give Claude material that reflects what customers really do. Five kinds are especially useful: customers' own descriptions of their problems, the support questions they ask most often, the peak times when they look for help, the features they mention along with the ones they never bring up, and the way they talk about competitor solutions. With evidence like this, Claude can ground each persona (a profile of one customer type) in observed behavior instead of assumptions about who your customers are.